The supplier loop is steps 8 to 10 of the `supplier-quote-request` skill in the Claude for Manufacturing plugin, documented in `reference/supplier-loop.md`. It covers the stretch between a released RFQ package (the request-for-quote document suppliers bid against) and the bids that come back: who gets asked, what each supplier is sent, and who has not answered. The skill is written to draft, track and compare. It never sends, never awards, and never decides that a supplier who went quiet has dropped out, because every email and every decision belongs to the buyer.